The scope of HIPAA readiness on the Claude API is the entire organization, not an individual workload. Because Anthropic enforces it at that level, the same organization cannot be used for both HIPAA and non-HIPAA workloads. Requests from the non-HIPAA workloads might be rejected with the `400` error associated with HIPAA error handling. Workloads that do not require HIPAA readiness belong in a separate organization.